**The `MessageDisplay` hook event**

`MessageDisplay` is a hook event in the Claude Agent SDK for TypeScript, added in version 0.3.152. A hook registered for it works on assistant message text at the point where the text is displayed. It can do two things with that text: transform it, or hide it.